Someone who submits a large batch of session transcripts for memory curation in Claude Managed Agents should allow for a wait, because the transcript count is what drives the run time. The typical range for this job, called a dream and available in research preview, stretches from minutes up to a few hours. Progress is visible in the meantime: on a `running` dream, token totals are refreshed as the pipeline works, in the field named `usage`, or `Usage` for C# and Go.